**Symptom: a CLI rejects its credential inside a Claude Managed Agents cloud environment**

**What happens.** A secret was supplied as a vault `environment_variable` credential, yet the command-line client refuses it before making any request and complains about the key's format.

**Cause.** With this credential type, the agent's shell never holds the real value. It sees an opaque placeholder, and the real secret is substituted at egress, when the request leaves. That design is the first-class answer for cloud environments, but a client that validates the key's format locally inspects the placeholder and can reject it.

**Other cases where the vault credential does not fit:**
- The session runs in a self-hosted sandbox, where env-var credentials are not yet supported.
- The secret must never leave your infrastructure.
- The call depends on binaries that live on the host.

**Fix.** Move the authenticated call out of the container and into your orchestrator, the process that reads the session's SSE stream. On the agent template, declare a custom tool that describes only the inputs. No credential appears in the declaration (TypeScript):

```ts
tools: [{ type: 'custom', name: 'linear_graphql', input_schema: { /* query, vars */ } }]
```

At run time the agent requests the call by emitting `agent.custom_tool_use`. If the event is allowed, the orchestrator performs the call with the credentials it holds and sends the outcome back as `user.custom_tool_result`. The API key, token or service-account credential stays with the orchestrator, and the container never sees it.

**When to leave things alone.** If the environment is a cloud one and none of these exceptions applies, keep the vault `environment_variable` credential; it is the option to check first.